**Keeping Agent SDK transcripts in S3, Redis or Postgres**

A developer who wants session transcripts from the Claude Agent SDK for TypeScript stored in S3, Redis or Postgres can start from an example adapter for each backend. No npm package provides them, and they are not maintained as production code, so the developer copies the needed one from `examples/session-stores/`. The S3 file is `s3/src/S3SessionStore.ts`, the Redis file is `redis/src/RedisSessionStore.ts`, and the Postgres file is `postgres/src/PostgresSessionStore.ts`. These define the reference `SessionStore` classes `S3SessionStore`, `RedisSessionStore` and `PostgresSessionStore`. Whichever one is chosen, the resulting store is handed to `query()` as `options: { sessionStore: store }`.